Skipping the screenshot step is possible when Claude already has a handle for the thing it wants to click. Take a request to `claude-opus-5-6` to open example.com/docs and explain how to get started. After your application returns a text listing of the page's elements, the model's following turn can click the "Getting started" link directly by its tag, `ref_2`. Tags of this kind are element references, supplied by the `read_page` member of the browser use tool.